**Software research with the Product Hunt plugin for Claude**

Product Hunt is offered as a plugin in the Claude marketplace, at claude.com/marketplace/plugins/product-hunt. Its listing describes four uses: exploring more than a decade of Product Hunt launch history, comparing tools through community reviews, discovering startups worth researching, and creating and managing one's own launches in Claude. The first three uses concern research.

The material for that research is the record of Product Hunt launches, which reaches back over ten years. According to the listing, a user can work with it in three ways. Software tools can be compared using the ratings and reviews that the community has given them. Past leaderboards can be browsed. Recent startups can be gathered into a shortlist for investment research.

The plugin's capabilities come as a set of named tools. In this sense, "tool" means a function of the plugin, as distinct from the software tools being compared. Four of these functions carry names about searching and discovering:

- `find_alternatives`
- `find_investable_startups`
- `search_launches`
- `semantic_product_search`

The names line up with the stated uses. The name `find_investable_startups` echoes the shortlisting of recent startups for investment research, and `search_launches` echoes the exploration of launch history. The other two names, `find_alternatives` and `semantic_product_search`, fit the general aim that the listing words as "Discover and research software using more than a decade of Product Hunt launch history."